**Filtering on two products in one request**

*Claude Enterprise Analytics API: how do I pass more than one product? Comma-separated?*

Repeat the parameter instead. List parameters in the Claude Enterprise Analytics API use bracket notation: the parameter name ends in `[]`, and you include it once for each value. To request both chat and Claude Code, the query string contains:

```
products[]=chat&products[]=claude_code
```

Each extra value adds another `products[]=...` pair. Other list parameters, such as `group_by[]` on the cost and usage endpoints, follow the same pattern of one name-and-value pair per item.